# Annotated example: reading the usage object after a web tool call

When Claude uses the web fetch tool on the Claude API, the response's `usage` object can look like this:

```json
{
  "usage": {
    "input_tokens": 25039,
    "output_tokens": 931,
    "cache_read_input_tokens": 0,
    "cache_creation_input_tokens": 0,
    "server_tool_use": {
      "web_fetch_requests": 1
    }
  }
}
```

`web_fetch_requests` is the number of fetches, and here it is 1. No fee attaches to that number. The cost sits in the token fields, because fetched content that enters the conversation context is billed at standard token rates.

`input_tokens` is about the size of a large 100 kB documentation page, which typically runs to some 25,000 tokens. An average 10 kB webpage would take around a tenth of that, near 2,500. At the far end, a 500 kB research paper PDF is about 125,000 tokens, and the fetch counter would still read 1. Since the counter says nothing about size, the safeguard is the `max_content_tokens` parameter, set to a limit that suits the use case and the budget, so that an unexpectedly large document can't consume excessive tokens.

A response that involved web search reports a different counter:

```json
{
  "server_tool_use": {
    "web_search_requests": 1
  }
}
```

This field, found at `usage.server_tool_use.web_search_requests`, relates to a separate charge, because searches are metered. The unit is the search and not the result, so a query that brings back many results is one use, the same as a query that brings back few. A search that fails with an error isn't billed.